Riders of a bike-share service ask its assistant which docks have bikes left, and the answer must come from live data. When the app moved to Claude Sonnet 5.6, which rejects forced tool use with a 400, the developer changed `tool_choice`, the Claude API setting that controls tool use, to this:

```json
{"type": "auto"}
```

The errors stopped, but the guarantee went with them. Under `auto`, Claude decides whether to use a tool, so a response may contain no call.

Three steps cover the gap. First, the prompt states the expectation outright: "Use the get_dock_status tool to answer." The same wording suits any tool, as in "Use the get_weather tool to answer." Second, the app inspects each response for a tool call before showing the rider anything. Third, it retries the request when none was made.